**Q:** I'm building a Windows app on the Zoom Video SDK. My plan is to subscribe to each person's video as soon as `onUserJoin` fires, since that's when they arrive. That's the right place, isn't it?

**A:** No. The singleton hierarchy guide in the Zoom plugin of Anthropic's knowledge-work-plugins repository says to subscribe in the `onUserVideoStatusChanged` callback, not in `onUserJoin`. When `onUserJoin` fires, the user's video may not be ready yet, and `subscribeWithView` can fail with error 2. The guide marks this version as wrong:

```cpp
// WRONG - user's video may not be ready yet
void onUserJoin(..., userList) {
    user->GetVideoCanvas()->subscribeWithView(hwnd, ...);  // Error 2!
}
```

Move the `subscribeWithView` call into `onUserVideoStatusChanged`, so that it waits for the change in video status.